**Iterating on designs with Claude without the API**

Some frontend design work calls for an interactive setting, where a design is generated and then revised on a canvas, and it does not need to run through Claude API calls. Anthropic has a product for that case, one that pairs a canvas with design tools so that Claude can produce designs and keep iterating on them interactively. The product is called Claude Design.